Once a flow has been added to a commerce agent, the project's `CLAUDE.md` should show that the flow is indexed and which backend methods were wired; this goes under `## Commerce agent decision record`. The user is also pointed to `/author-commerce-evals` for building the eval suite. Updating that record and making that suggestion is the last item of the `/add-commerce-flow` command in the commerce-builder plugin from anthropics/commerce-agents.